A 403 whose message starts with `Requests sent from a sandbox with restricted network access are not allowed to set` concerns vault credential requests. The Claude API sends it to code in a `limited` cloud sandbox of Claude Managed Agents (beta, header `managed-agents-2026-04-01`) when the request fails because of what it set in `auth`. In the C# and Go SDKs that field is written `Auth`. As with the other sandbox-restriction errors, the fix is to make the call from outside the sandbox.